Customers of a sales coaching app connect Zoom in the morning, and by lunch their requests fail. The product's engineer does not want to ask them to sign in every hour. Per the zoom-oauth skill in the partner-built Zoom plugin (anthropics/knowledge-work-plugins), access tokens from the user authorization flow expire after 1 hour and are renewed with the refresh token:

```bash
POST https://zoom.us/oauth/token?grant_type=refresh_token&refresh_token={REFRESH_TOKEN}

Headers:
Authorization: Basic {Base64(ClientID:ClientSecret)}
```

The header carries the app's Client ID and Client Secret, Base64-encoded. Two rules accompany the call. The app should always use the latest refresh token for the next request. If the refresh token itself expires, the app redirects the user to the authorization URL, `https://zoom.us/oauth/authorize`, to restart the flow.